`thinking_turns` counts assistant turns, not thinking blocks. When `clear_thinking_20251015` applies `keep: {type: "thinking_turns", value: N}`, the assistant turn in progress counts toward N, and so does any turn that contains no thinking blocks. With N set to 2, the window covers the turn in progress plus the assistant turn before it, whether or not that turn included thinking. This strategy, thinking block clearing, is part of the Claude API's context editing beta (header `context-management-2025-06-27`).